"Ask before edits" is the default mode of Claude for Google Workspace, Anthropic's add-on for Google Docs, Sheets, and Slides. In this mode, each change that Claude wants to make to the open file appears as an approval card, and Claude waits for the user's approval. Anthropic described the mode in its October 6, 2026 announcement of the add-on's public beta.